Model access settings are an administrative feature for Claude Enterprise plan organizations. They control which Claude models members can use, and they cap the effort level (the amount of computation applied per response) that members can select on each model. Both controls can be set for the whole organization or for specific custom roles. The settings are located in Organization settings > Models. Primary Owners and Owners can manage them, as can any member whose custom role grants the Identity & Access permission.